`phone:master` is associated with Zoom Phone's call log and recording APIs, according to the classic OAuth scopes reference in the Zoom plugin for Claude. For call logs, this classic scope covers "List call logs", "Get account's call logs", "Get call log details", "Sync user's call logs", "Delete a user's call log" and "Get call QoS". For recordings and voicemail it covers "Get call recordings", "Get user's recordings", "Download a phone recording transcript" and "Update Voicemail Read Status". The scope applies to all sub accounts' Zoom Phone information.